**Briefing: ACE, Caylent's Anthropic Consulting and Engineering practice**

*What it is.* ACE stands for Anthropic Consulting and Engineering. It is the newest practice at Caylent, the AWS cloud consultancy profiled in Anthropic's customer case study, and it has been powered by Claude from its first day.

*When it started.* Caylent launched ACE in April 2026. The launch advanced the company's role as a Preferred Services Partner in the Claude Partner Network.

*How it delivers.* ACE uses forward-deployed teams, meaning Caylent staff who embed inside the customer's organization. Their job there is to build the integrations and the internal capabilities that make AI adoption stick.

*What it runs on.* Claude Code is used at every stage of an ACE engagement. Customers of the practice can also use DevBench, the harness that Caylent built internally for large engineering backlogs. Inside Caylent, DevBench compresses hundreds of hours of effort into 10 to 20, according to the case study.

*Who was asking for it.* At the time of the case study, demand for ACE work was concentrating among software-intensive enterprises. Caylent's team described a change in what these companies wanted to know: "They have stopped asking whether AI belongs in the software development lifecycle and started asking how to operationalize it."